The shell startup files `~/.bashrc` (bash) and `~/.zshrc` (zsh) can hold the API key for the Claude Platform `ant` CLI, which reads it from `ANTHROPIC_API_KEY`. Append an `export` line to the file for your shell, then run `source` on that file. For bash:

```bash
echo 'export ANTHROPIC_API_KEY=sk-ant-api03-...' >> ~/.bashrc
source ~/.bashrc
```

A zsh user runs the same two commands with `~/.zshrc` in place of `~/.bashrc`.